**Field guide: the five settings of hookify's `block-dangerous-rm`**

Hookify, a plugin in the anthropics/claude-plugins-official GitHub repository, describes each rule in a markdown file whose settings sit in YAML frontmatter, the key-value block between two `---` lines at the top. The example file `plugins/hookify/examples/dangerous-rm.local.md` uses five such fields to define a rule that blocks dangerous `rm -rf` shell commands:

```yaml
---
name: block-dangerous-rm
enabled: true
event: bash
pattern: rm\s+-rf
action: block
---
```

Each field answers one question about the rule.

- **What is the rule called?** The `name` field gives it the identifier `block-dangerous-rm`.
- **Is it switched on?** The example sets `enabled: true`, so the rule is on.
- **What does it watch?** With `event: bash`, the rule looks at `bash` events.
- **What text triggers it?** The `pattern` field holds the regular expression `rm\s+-rf`. A match needs `rm`, followed by at least one whitespace character (that is what `\s+` means), followed by `-rf`. A command such as `rm -rf /tmp/test` contains exactly that sequence.
- **What happens on a match?** The `action` field is set to `block`.

The `name` and `enabled` fields identify the rule and turn it on. The other three define its behavior, which can be read as one sentence: on a `bash` event where `rm`, some whitespace and `-rf` appear in that order with nothing else between them, the action is `block`. According to the plugin's README, hookify rules take effect on the very next tool use with no restart, and the `/hookify:list` command lists all rules.